**Matching sandbox images to the server release**

Sandbox image settings have to agree with the server's release before the sandbox chart is upgraded to the new API. If an environment sets `image.tag` or `image.references`, compare it with the server's release. One deletion belongs to the same pass: drop `gke.sandboxAPIVersion` wherever it was set. Both tasks happen in each environment's `cma-values.yaml`, and they form step 2 of moving self-hosted Claude Managed Agents sandboxes on GKE from Agent Sandbox `v1alpha1` to `v1beta1`.